The address `mcp.windsor.ai` is the one that a Claude marketplace plugin for organic search and website traffic reporting connects to. That plugin, Windsor.ai for Organic Traffic, works with its data through Windsor.ai, and the component that makes the connection appears among the items included with it. On the listing, this connector carries the name Windsor Organic Traffic.